`rbac_group_` IDs identify the groups used in Plugins API installation settings, which control who can use an organization-owned plugin in a Claude Enterprise organization. A setting can apply to the whole organization or to one group. The IDs themselves are supplied by the group endpoints of User management.